**Q: I'm making my first custom skill for Claude and the examples I've seen have scripts and resources folders. I don't have any code to include. Do I need to create empty ones?**

No. A custom skill is a directory, and `SKILL.md` is the only file it has to contain. That file holds the instructions for Claude, with YAML frontmatter at the top. Everything else in this layout is optional:

```
skill_name/
├── SKILL.md       # required
├── *.md           # optional additional markdown files
├── scripts/       # optional executable code
└── resources/     # optional templates, data files
```

A folder containing nothing but `SKILL.md` meets the requirement. Add `scripts/` when you have executable code, `resources/` when you have templates or data files, and more `.md` files when the documentation needs splitting up.